# How to Search a Gmail Label in a Mail-Reading Skill

These steps follow the Gmail inbox traps guide in Anthropic's Small Business plugin. A Gmail label has both a display name, such as "Leads", and an ID, such as `Label_2`. The guide reports that only the display name works in a search, even though the Gmail connector's own documentation says to search by ID and to fetch IDs with `list_labels`. The documented route comes back empty without raising an error or a warning.

**1. Confirm the label.** Call `list_labels` to check that the label exists and to learn how many messages it holds.

**2. Search by display name.** Write the name after `label:`, and put quotes around a name that has more than one word.

```
label:Leads
label:AP
label:Support
label:"Client work"
```

**3. Cross-check any empty result.** Compare it with the count from step 1. When the search finds nothing but `list_labels` shows messages under the label, the fault lies in the query and not in the inbox.

**4. Hold back a false negative.** Never report "no messages" on the strength of a single empty label search.

The guide backs these steps with a comparison run on the same inbox at the same moment:

| Query | Form | Threads returned |
|---|---|---|
| `label:Label_2` | ID for "Leads" | 0 |
| `label:Leads` | display name | 201 |

In that test `list_labels` reported 219 messages under the label, which showed that it was real and populated. The zero from the ID form looked exactly like an empty label, and the message count is what exposes it as a failed match.